A used-car marketplace rewrites thousands of listings in overnight bulk jobs on Claude Platform on AWS. Its cloud engineer wants a data analyst to see those jobs in the web dashboard without being able to touch uploaded files, and asks whether AWS permissions can draw that line.

AWS IAM is the right place for it. The **Batches** and **Files** pages of the Claude Console both read and write through the AWS gateway, where the IAM actions for Claude Platform on AWS govern access. The engineer adjusts the analyst's IAM policy to control them.

The same holds for **Skills**, **Sessions**, **Environments**, **Credential vaults**, **Memory stores**, and **Webhooks**, and for the **Encryption keys** section of the Data retention page. It doesn't hold for every Console page: those that skip the gateway, such as **Usage** and **Cost**, bypass IAM action checks.